Which lines of the prompt does the agent really act on? An engineer maintaining a Claude agent that tidies infrastructure config files tallies this by hand across eval runs, planning to delete the most-followed rules on the theory that they generate the most work and expense.

The tally is an engagement census: a count of how many runs follow each instruction. It separates dead text from obeyed scaffolding. In one measured case it showed a forced-reasoning ritual fully ignored and a plan-file instruction obeyed in 17 of 20 runs.

The census says nothing about price, though. In that same case, deleting both saved nothing, since turn count and context growth bound the per-run cost. To learn whether an obeyed rule is expensive, the engineer removes it on the frozen model, registers a cost bar beforehand, runs the eval and compares the measured cost against that bar.